The five `skills` permissions in Google Cloud IAM for Claude Models on Google Cloud (Anthropic managed) split into two groups. `skills.create`, `skills.update`, and `skills.delete` go to the Admin and User predefined roles only. `skills.get` and `skills.list` go to Admin, User, and Viewer. Four routes come under `skills.get`:

- `GET /v1/skills/{skill_id}`
- `GET /v1/skills/{skill_id}/versions`
- `GET /v1/skills/{skill_id}/versions/{version}`
- `GET /v1/skills/{skill_id}/versions/{version}/content`